**Sharing a domain entry between hosts in a full Claude Tag Bundle**

A new host doesn't always need its own domain entry. If a Bundle can take no more entries, look for an existing one whose action, ports, methods and paths suit the host, and add the host there. Otherwise, make room by deleting an entry first. The Claude Tag API, a beta restricted to Claude Enterprise organizations, signals a Bundle at its domain limit with status `400` and the code `domain_limit_exceeded`.